At an agricultural software firm, two colleagues split the work on a Google Cloud project that uses Claude on Google Cloud's Agent Platform: Tomás looks after encryption keys and Hana looks after buckets. Tomás wants to change a key without having to restate Hana's settings.

The Claude API's beta update endpoint for Google-managed project data controls allows that:

```
POST /v1/organizations/providers/google/projects/{project_number}/data_controls
```

An update sends `cmek`, `storage`, or both. `cmek` is the customer-managed encryption key control, and `storage` is the customer-owned storage control. Leaving one out keeps that control as it is. Tomás sends `cmek` alone, and the storage control stays untouched. Hana can do the reverse by sending only `storage`. When they plan a joint change, a single request can carry both `cmek` and `storage`.